An agent that both writes code and does substantial lookup or retrieval has two sound choices for its advisor tool (beta) prompting on Claude Haiku 4.5. It can stay with the standard suggested system prompt blocks, which cover when to consult the advisor model and how to treat its advice. Or, where the application already computes a signal for workload type, that signal can decide when to swap in Anthropic's alternative Haiku coding block.